# Questions from a new administrator about the Desktop usage page

These answers apply to Claude Desktop third-party (Desktop 3P) deployments managed in the Enterprise Admin Console.

**Where do I find the page?**
Click **Analytics** in the user menu on claude.ai, or go to **Organization settings > Desktop 3P > Desktop usage**.

**I have the Admin role. Can I turn reporting on?**
The Admin role lets you open the page, but turning on the **Report desktop usage to this organization** switch takes an Owner or Primary Owner. The switch is under **Organization settings > Desktop 3P > Telemetry & updates**.

**Can a colleague who isn't a Primary Owner, Owner or Admin see the page?**
Yes, if that colleague's role from the **Admin roles** page includes the **Analytics** permission.

**The switch was just turned on. When does reporting begin?**
Each running app begins at its next configuration check. By default, these checks come every 10 minutes.

**Why isn't every member in the Team table?**
A member gets a row only after reporting usage, or downloading your organization's settings in Claude Code, within the period chosen at the top of the page.

**What does a row tell me?**
It gives the member's name, email, sessions, tokens, last active day and last settings download.

**How do I see dollars instead of tokens?**
Switch the page from **Tokens** to **Cost**, which shows estimated cost in US dollars when the period's reports include cost estimates. After you click a member's row to narrow the page to that person, cost isn't shown.